A podcast-archiving agent clicks an episode link that redirects twice before the audio begins to transfer, and sometimes the transfer breaks halfway. The browser use tool (`browser_toolset_20260801`) has an entry for each moment, placed in `state_changes` within the `browser_state` block of a tool result.

Put `download_started` on the result of the call during which the download began. It has a `download_id` that you assign and a `url`, which is the final address the file is served from after redirects.

```json
{ "type": "download_started", "download_id": "dl-1", "url": "https://example.com/audio/ep12.mp3" }
```

Send `download_failed` when the download fails or is canceled. It has `download_id`, `url` and an optional `error`, which holds the reason if the browser provides one.

```json
{ "type": "download_failed", "download_id": "dl-1", "url": "https://example.com/audio/ep12.mp3", "error": "Connection reset" }
```

When the browser gives no reason, leave `error` out.